**Usage, model and operation name in Claude Code traces**

A team tracing Claude Code requests could, from November 23, 2026 (version 2.1.331), read usage figures, the response's model and the operation name from its trace spans. The input token figure counts prompt cache tokens as part of its total; that figure is `gen_ai.usage.input_tokens`. The full set added was `gen_ai.usage.*`, `gen_ai.response.model` and `gen_ai.operation.name`, and the spans that carry them are named `claude_code.llm_request`.